Priyanka asks Claude to "fix up the status endpoint," and the session keeps stopping to ask whether the result is what she meant. She ends up judging every attempt herself.

Her request has no finish line that Claude can test. Claude Academy's AI-native SDLC playbook recommends stating a target and making it quantifiable, so that Claude can check the work without asking. This is part of building a feedback loop, in which Claude verifies its own output before an engineer sees it.

Targets of this kind read like the following:

- "All tests in test_status.py pass"
- "the screenshot matches the attached mock"
- "the endpoint returns 200 with the new field"

For her task, Priyanka could use the first or the third. Claude can then run the check and compare the outcome with the target.